# Comparing `groups` and `list` in sra_geo_fetch.py

The GEO/SRA data acquisition guide of the nextflow-development skill, in Anthropic's bio-research plugin, runs in five steps: fetch study information, review sample groups, download FASTQ files, generate a samplesheet, and run the nf-core pipeline. The second step offers two subcommands of `scripts/sra_geo_fetch.py` that show a GEO study at different levels of detail.

| | `groups` | `list` |
|---|---|---|
| Command | `python scripts/sra_geo_fetch.py groups <GEO_ID>` | `python scripts/sra_geo_fetch.py list <GEO_ID>` |
| What it shows | Sample groups, organized by data type and layout | Individual runs |
| Related option | Prints the names usable with `--subset` | Accepts `--filter` to restrict by data type |

The `groups` view is useful for studies with mixed data types. Every group has a count, a layout, a GSM range and an estimated size. The guide's example output has a PAIRED RNA-Seq group of 42 samples at 87.4 GB and a SINGLE RNA-Seq group of 7 samples at 4.5 GB, and it ends with the names available for `--subset`:

```
Available groups for --subset option:
  1. "RNA-Seq:PAIRED" - 42 samples (~87.4 GB)
  2. "RNA-Seq:SINGLE" - 7 samples (~4.5 GB)
```

A label in the same form appears when `list` is filtered:

```bash
python scripts/sra_geo_fetch.py list GSE110004 --filter "RNA-Seq:PAIRED"
```

Group names and sizes also feed the confirmation that the guide asks of Claude. It tells Claude to always fetch study info first so the user can see what data is available, and then, before downloading, to present the sample groups and sizes and ask through AskUserQuestion which subset to download.